Password trouble when joining a Zoom Video SDK session appears as two codes: 3008, Session_Need_Password, when a password has to be provided, and 3009, Session_Password_Wrong, when the one given should be checked. Code 3003, Session_Already_In_Progress, tells the app to leave first, and 3005, Session_Reconnecting, tells it to wait. Permissions are the suspect for 3002, Session_No_Rights, and the session name or token for 3001, Session_Join_Failed. The Windows troubleshooting guide in the Zoom plugin for Claude collects these as "Session Errors (3000+)".